The watchlist skill in the Common Room plugin has a specific next step for a champion who moved to an existing customer or to an account with an open opportunity: tell the account owner. No sequence is started without that owner. The skill learns customer status, owner and open opportunities by checking the champion's new company in Common Room.